Setting `allowed_callers` to `["direct"]` on a slow tool, or omitting the field, makes Claude call that tool itself in the Claude Messages API:

```json
"allowed_callers": ["direct"]
```

A direct call can be async. This matters with programmatic tool calling, where code written by Claude makes tool calls. Those calls can't be async, and a result with `status: "running"` for one of them is rejected with the 400 error ``a `tool_result` for a call made by a program``.